# Decision guide: should you set `artifactsDesignSystemsEnabled` in Claude Desktop on 3P?

Administrators of Claude Desktop on third-party (3P) who turn on Design and Slides also decide whether design systems come with them. Design systems are the brand and style templates that Claude follows when it builds a design or a deck. One configuration key, `artifactsDesignSystemsEnabled`, settles the question.

**You want users to have design systems.** Do nothing with this key. Design systems are on for as long as it remains unset.

**You want Design and Slides, but no design systems.** Set `artifactsDesignSystemsEnabled` to `false`. Design and Slides remain on. Confirm first that devices run Claude Desktop 19.9903.0 or later, because the key requires that version.

**Your users ask Claude to edit their design systems.** In Claude Desktop 20.10192.0 or later, a user can ask Claude, in a chat, a task, or a Code session that runs on the computer, to change a design system that they added on that computer. Setting the key to `false` ends this: while design systems are off, Claude can't change one. Keep the key unset if people rely on such edits.

**You worry about losing existing work.** Turning design systems off is not a deletion. Claude Desktop removes nothing, and a conversation that already uses a design system holds on to it. A deck started last week with the Acme brand keeps that design system in its conversation after the key changes to `false`.

| Goal | Key value |
| - | - |
| Design systems available | Leave unset |
| Design and Slides without design systems | `false` |